Adding turns to a Claude API agent loop raises its cost faster than the turn count itself rises. A late turn is more expensive than an early one because it carries everything accumulated so far: system prompt, tool definitions and the full history. Summing those ever-larger requests gives a total that tracks approximately the number of turns squared. The relationship is roughly quadratic rather than linear, and whole-conversation resending is its cause.